# Porting notes: carrying a header rewrite from Python to PHP and Ruby

A developer has a working Python fix for a proxy that reads `X-Api-Key` and needs the same behavior in PHP and Ruby. All three Anthropic SDKs, in their releases for Claude API version `2026-10-21`, send the key as `Authorization: Bearer <key>` and let you move it back per request. (TypeScript, C#, Go and Java set the header by hand instead.)

**Starting point, Python 2.0.0.** An `auth` function takes an `httpx2.Request`. When `request.headers.get("Authorization") == f"Bearer {api_key}"`, it executes `del request.headers["Authorization"]` and `request.headers["X-Api-Key"] = api_key`, then returns the request. It is registered with `DefaultHttpxClient(auth=...)` and runs on retries as well as first attempts.

**PHP: the hook becomes a middleware.** It receives a PSR request and a `$next` callable and returns the response:

```php
use Anthropic\Client;
use Psr\Http\Message\RequestInterface;
use Psr\Http\Message\ResponseInterface;

$sendXApiKey = fn (RequestInterface $request, callable $next): ResponseInterface => $next(
    $request->withoutHeader('Authorization')->withHeader('X-Api-Key', $apiKey)
);

$client = new Client(apiKey: $apiKey, requestOptions: ['middleware' => [$sendXApiKey]]);
```

Avoid the client's `extraHeaders` as a shortcut. A request with `extraHeaders` of its own replaces the client's set, and every `$client->beta` endpoint that needs a beta header has them.

**Ruby: a lambda with the condition kept.**

```ruby
send_x_api_key = lambda do |req, nxt|
  next nxt.call(req) unless req.headers["authorization"] == "Bearer #{api_key}"
  nxt.call(req.with(headers: {**req.headers.except("authorization"), "x-api-key" => api_key}))
end

client = Anthropic::Client.new(api_key: api_key, middleware: send_x_api_key)
```

Python's `if` turns into the `unless` guard. It passes through untouched any request that lacks the key, for instance one redirected to another origin.